The number 365 converts three working capital ratios into days. Accounts receivable over revenue, times 365, is DSO (days sales outstanding). Inventory over cost of goods sold, times 365, is DIO (days inventory outstanding), and accounts payable over cost of goods sold, times 365, is DPO (days payable outstanding). Receivables plus inventory minus payables make Net Working Capital, and ΔWC is the current figure less the prior one. All five definitions belong to `formulas.md` in the 3-statement-model skill of Anthropic's model-builder agent plugin, in anthropics/financial-services.